**Twenty laptops, twenty different configurations**

Priya leads platform engineering at a logistics company. Her developers each set up Claude Code their own way, and her wiki page of "recommended settings" gets ignored. She wants rules that hold no matter what someone changes locally.

Claude Code handles this through managed settings, the organization-defined policy that takes precedence over a developer's local configuration, apart from a few security-sensitive exceptions. Managed settings control which tools, commands, servers, and network destinations Claude can reach.

Priya has three ways to deliver them: from the Claude admin console, through her company's mobile device management (MDM) system, or as a file placed on disk on each machine. Delivery through the claude.ai admin console requires a Claude for Teams or Enterprise plan. Once the policy arrives, Claude Code enforces it, and the wiki page no longer has to carry the rules.